Before approving an install, an operations lead at a consulting firm asks a plain question: once this Zoom plugin for Claude is set up, what can an AI agent actually pull from Zoom, and from where?

The plugin, partner-built and kept in anthropics/knowledge-work-plugins, bundles an MCP server that Zoom itself hosts at `mcp-us.zoom.us`. Through that server an AI agent gets three kinds of access. It can run semantic meeting search, it can retrieve the assets linked to a meeting, and it can retrieve recording resources. The lead can therefore describe the main connector as search and retrieval over meetings and recordings, served from Zoom's hosted address. Zoom Docs and Whiteboard are handled by separate servers and are not part of this one.